**Private projects after member removal in Claude Team and Enterprise**

A private project in a Claude Team or Enterprise organization is one whose visibility was set to private. Once the team member it belongs to has been removed from the account, other members of the organization are not able to access it. Shared projects behave differently: those shared with the whole organization or with specific users remain available to those people after the removal.